**How to set up a streamed file-writing tool, one call per response, on the Claude API**

This setup suits an agent that writes large files and should request no more than one tool in each response.

**1. Turn on eager input streaming for the tool.** The `eager_input_streaming` field makes input fragments arrive as they are generated. Without it, the API holds each parameter until it is complete and validated.

```json
{
  "name": "write_file",
  "description": "Call this when the user asks to save content to a file",
  "eager_input_streaming": true,
  "input_schema": {
    "type": "object",
    "properties": {
      "path": {"type": "string", "description": "Destination path"},
      "content": {"type": "string", "description": "File body"}
    },
    "required": ["path", "content"]
  }
}
```

**2. Check your platform.** All models support the field on the Claude API, Amazon Bedrock, Vertex AI, Microsoft Foundry, Claude Platform on AWS and Claude Models on Google Cloud (Anthropic managed). Older Bedrock deployments (Opus 4.5 / 4.6, Sonnet 4.0 / 4.5, Haiku 4.5) have nonetheless returned 400 on it. Remove it there if that happens.

**3. Check your route.** With a custom `base_url`, a proxy or gateway may reject the field. Leave it out until the upstream is confirmed as the real API.

**4. Limit the calls.** The default `tool_choice`, `{"type": "auto"}`, lets Claude decide whether to use a tool, and a single response may hold multiple calls. Add the flag that restricts it to one at most:

```json
{"type": "auto", "disable_parallel_tool_use": true}
```

For a request where Claude must not use tools, send `{"type": "none"}`.

**5. Validate before writing.** Eager input is not validated by the API, so check it against the schema, and run the tool only when `stop_reason` is `tool_use`.